A team lead at a property management company wants Claude to look things up in the company's Ruby application instead of having staff paste records into prompts. One colleague wants full control over each lookup, another wants to watch the arguments arrive live, and a third wants the back-and-forth handled automatically.

Tools are the feature that fits: they let Claude call external functions. The Anthropic Ruby SDK offers three approaches to tool use, one for each colleague:

1. Manual tool handling uses `client.messages.create`, and the developer handles each tool call personally.
2. Streaming tools use `client.messages.stream` to get tool input as it streams.
3. The auto-looping tool runner, `client.beta.messages.tool_runner`, automatically executes tools and continues the conversation. It is in beta.

In all three, tools are passed as instances of `Anthropic::BaseTool` subclasses in the `tools:` parameter.